**Finding the right tool and requiring Claude to call one**

An application with a catalog of tools may want Claude to look through it and bring in just the definitions that the task requires. Claude Platform handles this with the tool search tool. In other cases a direct reply is unwanted, and the application needs Claude to respond with a tool call, either to some tool or to one particular tool. In the Messages API, that requirement is called forced tool use.